**Getting a sourced report in Claude Desktop on 3P**

A user who needs a report with sources, drawn from the web and from their connectors, can get one in Claude Desktop 20.24353.0 or later on third-party platforms (3P). The cost is notable, since one such message may send dozens of requests to the organization's inference provider, all counted against that user's token limit. To request it, the user opens the message box's **+** menu in Unified Claude, the shared tab for chats and tasks, and turns on **Research**.